The owner of a small HVAC firm wants to open her cold email by telling a property group how much she admires their portfolio. It feels polite to her.

Anthropic's outreach-composer skill, in the Small Business plugin, steers Claude away from that kind of opening. Its gotchas file calls "I've been following your work and I'm impressed by what you're building" the most recognizable line in cold email. Because everyone sends it, it signals a mass send in the first sentence, and nothing after it gets read.

The file's bad example:

```
I came across Ridgeline Property Group and was really impressed by the
portfolio you've built.
```

The good example:

```
Saw you filed for the Kellogg Street building. Congratulations.
```

The skill prefers a specific fact about the prospect because, in its words, "A fact beats a compliment." Citing a real detail also proves that someone actually looked.